**Oops, I closed the import wizard too early and never chose what to do with my duplicate projects. Do I have to run the whole import again to get that screen back?**

You don't. Claude Desktop on third-party (3P) offers the same two choices outside the wizard. Go to the **Projects** page, where **Merge into existing** and **Keep separate** appear in a row under the duplicate project's card. They also appear at the top of the duplicate project's own page. Use them if you closed the wizard before choosing, or if the wizard never showed you its **Duplicates** step, the step that handles imported projects named the same as existing ones.